**Q: I've disabled nonessential traffic in Claude Code. That covers the official plugin marketplace setup and gateway model discovery too, correct?**

Neither is covered by the environment variable `CLAUDE_CODE_DISABLE_NONESSENTIAL_TRAFFIC`. Official plugin marketplace auto-install has a separate variable, `CLAUDE_CODE_DISABLE_OFFICIAL_MARKETPLACE_AUTOINSTALL`, so set both if you want both off:

```bash
export CLAUDE_CODE_DISABLE_NONESSENTIAL_TRAFFIC=1
export CLAUDE_CODE_DISABLE_OFFICIAL_MARKETPLACE_AUTOINSTALL=1
claude
```

Gateway model discovery is a different case. It has an opt-in of its own, and `CLAUDE_CODE_DISABLE_NONESSENTIAL_TRAFFIC` has no effect on it.